**`ZOOM_CLIENT_ID` and `ZOOM_CLIENT_SECRET`**

`ZOOM_CLIENT_ID` and `ZOOM_CLIENT_SECRET` are the two `.env` keys that the Zoom Phone environment variable reference, part of the partner-built Zoom plugin for Claude, marks as required without any condition. `ZOOM_CLIENT_ID` is the OAuth app identity for Phone APIs. `ZOOM_CLIENT_SECRET` is used for OAuth token exchange. Both values are found in the same place: Zoom Marketplace -> General OAuth app -> App Credentials.

```
ZOOM_CLIENT_ID=
ZOOM_CLIENT_SECRET=
```